**`ParsedMessage` and `ParsedBetaMessage` return types since 2.17.0**

`ParsedMessage` and `ParsedBetaMessage` are the message classes for structured outputs in the Anthropic Python SDK. In version 2.17.0 (2026-12-03), `parse()`, the tool runner and message threads began returning these classes directly, as `stream()` does, instead of a generated subclass named `ParsedMessage[TypeVar]`. `ParsedTextBlock` and `ParsedBetaTextBlock` changed in the same way. Two effects followed: `repr()` stopped showing `[TypeVar]`, and the messages could be pickled.